**README: `cc-usage-pull`, an example shell tool for the Claude Code Analytics API**

`cc-usage-pull` downloads one day of an organization's Claude Code usage metrics with cURL. It talks to the Claude Code Analytics API, which is part of the Admin API on the Claude API.

**Configuration**

Export your credential as `ANTHROPIC_ADMIN_KEY`. The commands below assume a Console Admin API key. The API also accepts an access token with the `org:admin` scope, and a personal or service account key whose scope is the organization; such a key can do what its user or service account is permitted to do. Do not supply a workspace key or any other key limited to one workspace, because those don't work with this API.

**What the tool sends**

The key travels in the `x-api-key` header, the version in `anthropic-version`, and the query parameters (`starting_at`, `limit`, `page`) in the URL.

```bash
# first page
curl "https://api.anthropic.com/v1/organizations/usage_report/claude_code?\
starting_at=2025-09-08&\
limit=20" \
  -H "anthropic-version: 2026-10-21" \
  -H "x-api-key: $ANTHROPIC_ADMIN_KEY" \
  -H "User-Agent: YourApp/1.0.0 (https://example.com)"

# next page
curl "https://api.anthropic.com/v1/organizations/usage_report/claude_code?\
starting_at=2025-09-08&\
page=page_MjAyNS0wNS0xNFQwMDowMDowMFo=" \
  -H "anthropic-version: 2026-10-21" \
  -H "x-api-key: $ANTHROPIC_ADMIN_KEY" \
  -H "User-Agent: YourApp/1.0.0 (https://example.com)"
```

**Paging**

A cursor is an opaque token that a response hands back for fetching further records. The second command repeats the date and places the previous response's cursor in `page`. Pagination is stable, which suits large datasets.

**If you fork this tool**

Replace the User-Agent placeholder with your application's name, version and URL. Anthropic encourages integrations to set this header because it helps Anthropic understand usage patterns.